**Q: During an A/B test we flip users between Claude Opus 4.8 and Claude Sonnet 5.6. Does the reasoning survive in both directions?**

Only going forward. Every Claude model, Sonnet 5.6 included, reads thinking blocks from Claude Opus 4.8, Claude Sonnet 5, Claude Haiku 4.5, and earlier Opus, Sonnet, and Haiku models. Those earlier models read only each other's blocks, so Opus 4.8 answers without anything Sonnet 5.6 reasoned.

Claude Opus 5 is nearly as limited as a target: it reads that earlier group's blocks and its own, and nothing else.

You don't need a separate history for each model. Keep sending the whole conversation with its thinking. Blocks that the current model can't use are dropped for that one request and never cause an error.